"Claude Code in Financial Services: From Analyzing Data to Modernizing Legacy Systems," an on-demand webinar from Anthropic, lists financial services best practices among the things viewers will learn. Those best practices take the form of workflows, which Anthropic describes as proven, for three areas: trading data analysis, risk modeling, and regulatory compliance.